A logistics firm runs a dispatcher assistant on Microsoft Foundry, pointed at a deployment of `claude-opus-5-5-fast`. While planning the move from Claude Opus 5.5 to Claude Opus 5.6, the developer searches the request code for a speed setting to adjust and finds none.

On Microsoft Foundry, the deployment sets the speed instead of the `speed` request parameter. Choosing between fast mode, the higher-speed option, and standard speed therefore means choosing which deployment receives the request.

For code migrating from Claude Opus 5.5, the two options are a `claude-opus-5-6` deployment for standard speed, or the existing `claude-opus-5-5-fast` deployment for fast mode. If dispatchers need fast mode during live routing, the firm keeps that traffic on `claude-opus-5-5-fast`. Work such as end-of-day summaries can go to a `claude-opus-5-6` deployment at standard speed.